The Messages API is the API through which Claude Platform delivers programmatic tool calling, a feature that lets Claude drive your tools from code running in a code execution container. Support is limited to select models, so the model has to be on the feature's list for the platform in use. Managed Agents is marked "Not available" for this feature. The request also needs the code execution tool at version `code_execution_20260120` or later.